An engineer maintaining a code-review bot keeps one hard-coded list labeled "Bedrock models that can decline a request". The bot calls Claude through both Amazon Bedrock and Amazon Bedrock (bedrock-runtime), and one list can't describe both.

What the list tracks is classifier refusals in the Messages API. A refusal is an HTTP 200 response with `stop_reason` set to `refusal`, returned when a safety check declines the request. The two platforms list different models for it. Claude Fable 5.2, Claude Mythos 5.2, Claude Opus 5.6 and Claude Sonnet 5.6 appear only for Amazon Bedrock (bedrock-runtime). Claude Mythos 5 goes the other way and appears only for Amazon Bedrock.

If the engineer keeps a list, it needs a separate entry per platform. The bot should also check `stop_reason` before reading the content, because that field identifies a refusal directly.